Aiko writes an MCP server that transcribes long lecture recordings. Clients need to learn when they can start asking for status, and her first idea is to put the job details straight into the reply to their request.

The earlier proposal #1391 suggested altering the response in that manner, but the Model Context Protocol proposal SEP-1686 (Tasks, created 2025-10-20) took another route. When a server creates a task, a piece of work whose state and results can be queried by task ID, it sends a `notifications/tasks/created` notification to signal that the task is ready for polling. The initial response does not return task metadata synchronously. The notification is required for servers that create tasks, so Aiko's server sends it for each transcription task.

These rules belong to the experimental `2025-11-25` tasks feature, preserved as a historical record; the current specification is authoritative.